An appliance retailer's help desk routes customer questions among Opus, Sonnet and Haiku models. The developer is about to stop resending product manuals with each request and needs an allowlist of model IDs for the router.

Storing a manual once and citing its `file_id`, the ID returned at upload, is the job of the Files API. In these three families it supports:

- Opus: `claude-opus-5-6`, `claude-opus-5-5`, `claude-opus-5`, `claude-opus-4-8`, `claude-opus-4-7`, `claude-opus-4-6`, `claude-opus-4-5-20251101`
- Sonnet: `claude-sonnet-5-6`, `claude-sonnet-5-5`, `claude-sonnet-5`, `claude-sonnet-4-6`
- Haiku: `claude-haiku-5-5`, `claude-haiku-4-5-20251001`

Two of the IDs end in a date, and the allowlist should copy them exactly. Each routed model must also support the type of file being referenced. Product photos are covered on all current Claude models, while model support for PDF manuals is given in the PDF documentation.